**Claude and consistent moderation policy decisions**

Claude, used as a content moderator for user-generated content, draws on its advanced reasoning capabilities to interpret complex moderation guidelines and apply them uniformly. That uniformity helps ensure all content is treated fairly. It also lowers the risk of inconsistent or biased moderation decisions, which can undermine the trust that users place in a platform. A need for consistent policy decisions is one of the indicators for choosing Claude over a traditional ML or rules-based approach.